**Compacting again: coverage, kept turns and bound thinking**

Compacting again means sending a Claude API compaction request for a conversation that already holds a compaction block (beta, `compact-2026-09-04`). The new block covers the old summary and every message after it in that request. Turns you leave out become the new block's kept turns, the turns that follow it. On models with preserved thinking, such as `claude-opus-5-6`, thinking produced while a block is in place is bound to that block and stays valid through later compactions that meet the conditions for kept thinking.